Eight supplier invoices arrive at a small bakery as scanned PDFs, and the owner wants to copy the amounts into a spreadsheet without retyping them. He would rather not leave his conversation with Claude to do the conversion.

With the GetSearchablePDF connector added to Claude, the steps are short. He attaches the PDFs and asks Claude to make them searchable, which means giving each scan a text layer whose words can be searched, selected and copied. A panel appears in the conversation and shows progress. When the work finishes, the same panel offers a Download button for each file.

The limit is 10 files at a time, so his eight invoices fit in one go. A stack of fourteen would exceed that number and would need to be split into more than one round.